When an author and a referee clash, or a trainee and a principal investigator (PI) do, one common source of the conflict is a misunderstanding about the category of the project. Behind that misunderstanding there is often a failure to spell out clearly the criteria by which the work should be evaluated. This explanation comes from the Optimization Function Selection skill in the bio-research plugin, published in anthropics/knowledge-work-plugins on GitHub.